**Malformed text versus cut-off JSON in the Anthropic TypeScript SDK**

Some text fails as JSON for reasons other than ending early. A closing bracket may fail to match the innermost bracket still open, as in this input:

```
[1}
```

Alternatively, an unrecognized word or character, a backslash included, may appear outside any string. Neither case is truncation, and neither gets repaired in `@anthropic-ai/sdk`, the Anthropic SDK for TypeScript. The component that draws this line is the SDK's vendored partial JSON parser, whose locally changed `parser.ts` lives in `src/_vendor/partial-json-parser`.